**Additional allowed domains for Claude Code cloud sessions**

**Additional allowed domains** is a row under the **Allow network egress** toggle at **Organization settings > Capabilities**. With the unified HIPAA configuration applied, an Owner uses it to add hosts for Claude Code cloud sessions in personal environments. Each host needs its exact name, such as `registry.example.com`. Cloud sessions skip wildcard entries such as `*.example.com`, and they skip internal names such as those that end in `.internal` or `.local`.